**Q: With Vylo connected, Claude can clean up my meeting summaries or delete old transcripts for me, right?**

No. The Vylo connection to Claude is read-only. Vylo's Claude marketplace listing states the limit this way: "Claude can see your meetings, summaries and transcripts, and can change nothing." Vylo is the product that records your meetings and writes the English notes; through the connection, Claude can look at those meetings, their summaries and their transcripts in order to answer your questions about them. Editing a summary, removing a transcript or otherwise altering what Vylo holds is outside what Claude can do through this connection.